**Q: Our teams keep arguing over who is responsible for which piece of the agent stack. Is there a sensible way to divide it?**

Anthropic's article "Don't let infrastructure slow down your agent build" suggests a simple four-way split. The team building the agent owns the evaluation harness, which runs and scores test cases, and the observability platform, which stores run transcripts. System owners own the MCP servers in front of their systems and the capacity behind them. Security and data governance own access and retention. The business owns the test set and the expert time needed to review results. The article says it helps to agree on this ownership.